**Are the 5.5 models all previous-generation?**

*My config lists older Claude models next to Claude Opus 5.6 and Claude Sonnet 5.6. I assumed that everything numbered 5.5 is the previous one in its family. True?*

That holds for Opus and Sonnet, but not for Haiku. The previous model in each family, with its Claude API ID, is:

- Opus: Claude Opus 5.5, `claude-opus-5-5`
- Sonnet: Claude Sonnet 5.5, `claude-sonnet-5-5`
- Haiku: Claude Haiku 4.5, `claude-haiku-4-5-20251001`

Claude Haiku 5.5 (`claude-haiku-5-5`) is the Haiku model for fast, cost-effective tasks, and Claude Haiku 4.5 is the previous one. Copy the IDs exactly: the Haiku 4.5 ID ends in the suffix `20251001`, and the IDs for Opus 5.5 and Sonnet 5.5 have no such suffix.